If one session keeps working while you prepare a self-hosted Claude Managed Agents deployment for an upgrade, interrupt its agent so that the drain can complete. To find such a session, first have your clients stop sending messages. Then open a second terminal pointed at your self-hosted server and watch the output of this command until nothing is listed as running:

```bash
ant beta:sessions list --status running
```

Kubernetes and Docker Compose deployments both begin the drain this way.